Someone building a dashboard for a hotel chain has a working request that labels guest comments, yet he is unsure where the labels end up. He has started writing a helper to pull text out of the reply and decode it himself.

That helper is unnecessary with structured outputs, the Claude API feature that makes a response follow a JSON schema. In the Python SDK, a call to `client.messages.parse()` with an `output_format` puts the parsed result on `response.parsed_output`:

```python
from pydantic import BaseModel

client = Anthropic()

class Classification(BaseModel):
    category: str
    sentiment: str

response = client.messages.parse(
    model="claude-opus-5-6",
    max_tokens=1024,
    output_format=Classification,
    messages=[{"role": "user", "content": "Classify this feedback: Lovely room, noisy hallway."}],
)

print(response.parsed_output)
```

The last line prints the structured classification. His dashboard code can take its data from that same attribute.